Before releasing a freight-tracking assistant, a developer wants to prove that her alert handler fires when the company's own encryption key stops working. She searches for a "send sample" button and finds none.

With organization webhooks (beta, Claude API), the two events for customer-managed encryption keys, `external_key.failed` and `external_key.recovered`, have no test event. Nothing starts them except a real refusal by the organization's key management service (KMS). She can exercise her handler's parsing by passing it a payload in the event format:

```json
{
  "type": "event",
  "id": "whe_8c1d5e2a9f4b7036d1e8a5c2f9b40d73",
  "created_at": "2026-11-20T09:14:07.482913Z",
  "data": {
    "type": "external_key.failed",
    "id": "ekey_011CZkZFr7KpXc4nMgSvQh3w",
    "organization_id": "org_011CZkZBj9RsYd3wNcHvKq6t"
  }
}
```

An actual delivery from Anthropic happens only after her KMS has really refused the key.